# Worked Example: Tracing Failed Checks in a Ledger Reconciliation Report

Suppose an accountant gives Claude a TRES Finance Ledger Reconciliation export in which checks fail. The case is hypothetical; the steps come from the playbook of the `tres-report-analyzer` skill in the TRES Finance plugin for Claude Code. (T) columns are in tokens and ($) columns in fiat.

On the Inventory Reconciliation tab, several assets show a non-zero Check (T) or Check ($), which the playbook treats as inventory discrepancies. Claude counts passing and failing assets and names the top 3 failures by absolute check amount. The Cost Basis Roll Forward report has an Inventory Reconciliation tab with the same structure.

On Historical Token Reconciliation, some assets have a non-zero Check Open (T) and others a non-zero Check Close (T). Either means the on-chain balance and the book balance differ. Claude reports the number of assets with open drift, the number with close drift, and the largest drift amounts, then does the same in fiat on Historical Fiat Reconciliation.

The Roll Forward Reconciliation tab narrows the problem to wallet and asset pairs. Wherever "Historical Close - Expected Close" is non-zero, the roll-forward for that pair does not balance. Claude tallies passing and failing balance IDs, lists the top 5 largest discrepancies, and notes whether they cluster on particular wallets or platforms.

This export happens to include a raw_data tab, so Claude checks it too. It gives the count and total of non-zero Slippage (T) and Slippage ($) values and counts False entries in Has Price?, since missing pricing causes fiat check gaps. It also looks for the same wallet, platform or asset recurring among the failures.